**Quickest way to check that a new Claude Tag channel manager actually has access?**

Ask them to open the channel's Configure page, which opens on claude.ai from the **Configure** link in any Claude reply in that Slack channel. An active channel manager, meaning someone assigned to set up Claude for that channel, sees the **Default model** card on the **General** tab and the repository and access bundle cards on the **Tools and access** tab. Members without the role don't see those cards, so their presence confirms the setup.

When the cards are missing, check that the person is a member of the channel in Slack, and look behind **Add managers** on the channel's page for a **Not in effect** label.